Three tools make up the toolset of a Claude marketplace plugin whose job is browsing documentation for accessible UI components: `list_react_aria_pages`, `get_react_aria_page_info` and `get_react_aria_page`. Each tool name contains `react_aria`, and the plugin that provides them on claude.com is React Aria. It uses the React Aria documentation content hosted at https://react-aria.adobe.com.